Implementing the components of a Claude Code plugin, in Phase 5, draws on up to five skills as needed: skill-development, agent-development, hook-development, mcp-integration and plugin-settings. A sixth, command-development, is reserved for the legacy `commands/` layout. Earlier, component planning in Phase 2 relies on plugin-structure, and during validation in Phase 6 the agents use skills automatically. This is the skill-loading plan of `/plugin-dev:create-plugin`, a command in Anthropic's plugin-dev plugin.